# One advisor, two ways to configure it

Claude Platform's advisor is a beta feature in which a faster, lower-cost executor model consults a higher-intelligence advisor model for strategic guidance while it works. The Messages API and Claude Managed Agents both offer it, but they expose it in different places.

On the Messages API, the advisor is a tool. The request's `tools` gets an entry of type `advisor_20260301`, whose `model` field names the advisor model, and the request carries the beta header `advisor-tool-2026-03-01`. This tool takes `max_uses`, `max_tokens` and caching options. The advisor's guidance comes back in the response as `advisor_tool_result` blocks.

Claude Managed Agents treats the advisor as a property of the agent, so no tool definition is involved. The setting sits in the agent's `multiagent` block, where the ellipsis stands for the advisor model:

```
"advisor": {"type": "enabled", "model": ...}
```

With that setting in place, the session's primary thread can consult the named model in the middle of a turn. The setting has no `max_uses`, `max_tokens` or `caching` option, and the advice is delivered as thread events on the session's event stream.

| | Messages API | Claude Managed Agents |
| --- | --- | --- |
| Where it is enabled | The request's `tools` | The agent's `multiagent` block |
| What is added | Tool of type `advisor_20260301` | `advisor` with type `enabled` |
| `max_uses`, `max_tokens`, caching | Available | Not available |
| How advice arrives | `advisor_tool_result` blocks | Thread events |

A developer who needs any of those three options has to use the Messages API tool.